While tuning a firewall rule, a network administrator at a manufacturing firm keeps re-running a connection check every couple of seconds. Some of his attempts come back with status 429.

The check is the Claude API's beta Test a Telemetry Destination endpoint, which sends one test span to an OpenTelemetry destination registered for the organization:

```
POST /v1/organizations/telemetry_destinations/{destination_id}/test
```

Callers should wait 10 seconds between tests of one destination. A request that arrives sooner than that may be answered with status 429, which explains what he is seeing. The wait is stated per destination, counted between tests of the same `destination_id`. He adds a 10-second pause to his loop, changes the rule, waits, and then tests again.